**What is BlueFlame AI, and what does it do with Claude?**

BlueFlame AI is a small financial services company based in North America, profiled in an Anthropic case study as a customer of the Claude Platform. It uses Claude to give small investment teams enterprise-grade analytical capabilities. In practice, a lean team can work through vast sets of documents and uncover insights at institutional scale, meaning the scale of analysis expected of a large institution. The team does not need technical expertise of its own in-house to do so.